**Sending Claude apps gateway traffic through Amazon Bedrock**

*I'm new to the Claude apps gateway and we're an AWS shop. How do I make it use Bedrock, and where do my AWS keys go in the config?*

Add a `bedrock` entry with a region to the `upstreams` list in `gateway.yaml`, which controls where inference goes. In the preferred form, no keys appear in the file:

```yaml
upstreams:
  - provider: bedrock
    region: us-east-1
    auth: {}
```

The empty `auth` block makes the gateway use the AWS SDK's default credential chain. That chain covers environment variables, `~/.aws/credentials`, an ECS task role, EC2 instance metadata, and IRSA (an IAM role tied to a service account) on EKS. In production, give the gateway pod an IAM role instead of embedding static keys in a container image.